Marcus, a technical writer, was halfway through a long instruction to Claude Code when he set it aside to deal with something else. The next morning he finds that the session's process was stopped overnight and assumes his draft is gone.

If he put it aside with `Ctrl+S` while attached to the background session, Claude Code kept it. Attaching means entering the full conversation of a session that otherwise runs without a terminal, and `Ctrl+S` stashes the prompt being typed. The stash stays with the session when its process is stopped or restarted. Marcus reopens the session and presses `Ctrl+S` again to restore the stashed text.

One part is lost: pasted content in the stash doesn't survive the restart, so the error log he had pasted into the draft has to be pasted again. Agent view, which manages background sessions, is in research preview, and its shortcuts may change.